**Q: I tried Personal Finance in Claude and it's not for me. How do I quit it completely?**

Unlink every bank. Go to Personal Finance (the beta for Pro, Max, and Ultra plans in the US) and open your linked accounts: on the web and Claude Desktop, click the three-dot menu ("...") and then "Manage linked accounts," and on iOS and Android, tap the gear icon. Select "Unlink all banks." Since that removes your last bank, the dashboard resets permanently, deleting widgets, their settings such as budgets, and your setup answers. You can also disconnect Claude at my.plaid.com. Plaid is the network Claude uses to connect to banks, and that is Plaid's own site for managing your connections.